A contracts manager at a logistics company compares a software subscription's liability limit with the figure her team usually accepts. The numbers match, and she wonders whether she can tick the box and move on.

The saas-msa-review skill says no. It is part of the commercial-legal (Commercial Counsel) plugin in Anthropic's claude-for-legal GitHub repository, and its view is that "the cap amount is the least important part of the cap." It has Claude treat limitation of liability as a four-step procedure instead of one check against the team's playbook of negotiating positions. Claude first asks whether the cap covers all liability or only direct damages. It then examines the cap base, meaning which fees the cap is calculated from. Third comes the cap's interaction with carveouts, the claims left outside it. Last, Claude looks at the playbook's position on each dimension. The result is a draft for attorney review.